Mei tracks trademark renewals for a small cosmetics brand. Her company's portfolio system is Anaqua, but she won't have a login for another month, and she asks whether she can keep a list of registrations in the meantime. The ip-legal plugin in Anthropic's claude-for-legal repository works without Anaqua connected. In that case the portfolio lives in `portfolio.yaml`, at `~/.claude/plugins/config/claude-for-legal/ip-legal/portfolio.yaml`, and Mei updates it by hand.

What she gains from connecting later is automation: with Anaqua connected, the plugin's renewal-watcher can pull the portfolio register automatically. The plugin's cold-start-interview skill includes both points in its example of what Claude says when Anaqua isn't connected, alongside the steps for adding it.